A vice president built a template with colored notes telling whoever fills it what each area should contain. She suspects that her data file does not cover every box, and she wants that noticed before anything is changed. Phase 2, content mapping, of the pitch-deck skill in Anthropic's anthropics/financial-services repository covers this stage.

The skill tells Claude to open and visually review the template first, in order to understand its structure, style and existing content before modifying it. Claude then analyzes the structure to identify all placeholder areas and content boxes, and maps the source data to the corresponding template sections, with guidance from the reference file `slide-templates.md`. It also identifies the placeholder guidance boxes, which are the colored instruction boxes left by the task creator, such as her notes. The phase ends with Claude noting any data gaps or mismatches, and `slide-templates.md` describes how to resolve them.